A green connector in claude.ai marks the point at which QuickDesign is connected: the user has clicked Allow and claude.ai has obtained a token in the background. Before that, anyone not yet signed in logs in with their usual QuickDesign email and password, or through a magic link. Both the login and the OAuth consent take place in the popup that claude.ai opens at `my.quickdesign.io/mcp/authorize` when the connector is added.